The Music Generator plugin for Claude, a chord arranger that turns supplied MIDI notes into instrumental audio files, includes two components. One is Music Generator Megascenes, which connects to megascenes.com. The other is named `midi-arrangement-megascenes` and is meant for requests for an instrumental arrangement of supplied MIDI notes. Both appear under "What's included" on the plugin's Claude marketplace listing.